**Q: Reviewing a colleague's pull request for EFS onboarding. It has two Admin API calls against a customer's linked workspace: one attaches the bucket, the next disables Anthropic Human Review. Approve?**

Ask for a change first. When you turn on Enterprise Frontier Safeguards (EFS) in a workspace that is already linked to a customer, attaching the bucket and turning off Anthropic Human Review belong in a single request, so those two calls should be merged. While you're reviewing, confirm that the merged request points `transcripts_storage` at the same bucket as `safeguards_storage`, and that the credential is one that can attach storage. The code should also handle a `baa_confirmation_required` response, which means a new linked workspace has to be created in the Claude Console instead.